**Default value of `thinking.display` in the Claude API**

The `display` field inside `thinking` chooses which text Claude's thinking blocks hold, and its default depends on the model. It is `"omitted"`, which leaves the blocks empty, on Claude Fable 5.2, 5.1 and 5, Claude Mythos 5.2, 5.1 and 5, Claude Mythos Preview, Claude Opus 5.6, 5.5, 5, 4.8 and 4.7, Claude Sonnet 5.6, 5.5 and 5, and Claude Haiku 5.5. It is `"summarized"`, which fills the blocks with summary text, on Claude Opus 4.6, Claude Sonnet 4.6, Claude Opus 4.5 and Claude Haiku 4.5.